Combined Chat and Cowork is an account state in Claude where the message box no longer offers **Chat** and **Cowork** as separate options. Cowork is the way of working in which a user describes an outcome and Claude carries out the steps, such as reading files or creating documents. On a combined account nothing has to be selected beforehand: the user opens any new conversation and describes the task. The legacy step of clicking **Cowork** first applies only to accounts that still show both options.